**`permission_policy` inside a custom tool definition**

`permission_policy` belongs to the individual custom tool in Claude Managed Agents, as a sibling of `input_schema`. It accepts `always_allow`, `always_ask` or `auto`. Leaving it out is the same as choosing `always_allow`. Because each definition carries its own value, tools on one agent can differ.

```json
{
  "type": "custom",
  "name": "get_weather",
  "description": "Fetch current weather for a city.",
  "input_schema": {
    "type": "object",
    "properties": {
      "city": { "type": "string", "description": "City name" }
    },
    "required": ["city"]
  },
  "permission_policy": { "type": "always_ask" }
}
```